Recommending an outcome and finalizing it are handled as separate stages, and a person has a decision point in each. The first stage, called Intake & Assessment (Subskill 1), ends in a recommendation on the prior authorization request. The second, Decision & Notification (Subskill 2), settles the decision under human oversight and creates the provider notification. Together these make up the Prior Authorization Review Skill, a Claude Code skill in Anthropic's Claude for Healthcare plugin.